**Small changes that cost many output tokens**

A minor change to a long text file can take more time and output tokens than expected when the model regenerates the file from top to bottom instead of editing only the relevant part. The end product usually matches what a targeted edit would have produced. The extra cost does not apply to short files or to changes that touch most of a file. This whole-file rewrite habit appears more often in Claude Fable 5.1 than in Claude Fable 5.